Some passwords contain percent signs, and that detail matters to a crop-insurance quoting tool whose agents call a satellite-imagery service. The tool runs on self-hosted Claude Managed Agents with the egress gateway, and the developer is listing what earlier releases could have exposed.

If you use the egress gateway, look for `environment_variable` credentials whose value does either of these:

- contains `%25`
- ends in `%2`

Sandbox code could read those values, and an exposed secret stays valid until you replace it. The developer finds that the imagery password ends in `%2`.

Timing matters for the fix. Replace such credentials only after you upgrade every egress gateway, so that the replacements aren't exposed too. The developer schedules the password change as the step that follows the last gateway upgrade.